Part of your Amazon S3 setup may have been used before by a different Anthropic organization, possibly one that has since been deleted. Alternatively, your bucket name may be in use in another AWS account. Either situation affects External Storage (customer-owned storage, Enterprise Frontier Safeguards beta): the Admin API returns `failed_checks` holding a single object whose `check` is `already_registered`. With fixed IAM role names, for example `anthropic-efs-ingest`, a failure of that check during attach has one more possible cause, namely another organization's use of the same AWS account.